Two connected tools can look quite different in Claude: one may open its site for the user to edit by hand or through requests to Claude, while another may not offer that view. The difference comes from each connector's developer, who picks the views and actions it supports. Opening a tool's site in this way is a capability of some interactive connectors, the connectors that show live apps in Claude. Its rollout covers the web and Claude Desktop for accounts on the new Claude experience, and Claude Mobile doesn't have it yet.